**No prompt for an irreversible GitHub action**

A user on a third-party (3P) deployment of Claude Desktop may notice that an irreversible GitHub action was decided with no approval prompt, even though the per-tool `toolPolicy` holds no `"allow"` under that tool's exact name. This is expected under two conditions: the app is version 19.39161.1 or later, and the task is running in Auto mode. There the decision belongs to the safety classifier, which makes the exact-name entry unnecessary for GitHub's irreversible actions.